**Q: I see nothing about MCP anywhere in the Claude for Desktop interface. Is there a switch I have to flip first?**

The MCP UI elements show up in Claude for Desktop only if at least one Model Context Protocol (MCP) server is properly configured, so start with the configuration file. Servers go under the `mcpServers` key of `claude_desktop_config.json`. This macOS/Linux entry registers a compiled server named "weather":

```json
{
  "mcpServers": {
    "weather": {
      "command": "/ABSOLUTE/PATH/TO/PARENT/FOLDER/weather/target/release/weather"
    }
  }
}
```

Replace the placeholder with the absolute path to your binary, save the file, and restart Claude for Desktop. If the elements are still absent, check that the entry sits under `mcpServers` and that the path is correct.